"I've found the scarf I want for my sister. How do I actually pay for it?" Gareth Cruz, a bookkeeper shopping on his lunch break, had searched for presents inside Claude and settled on one. He was using Shop, a plugin from the Claude marketplace that recommends products from local stores up to the world's biggest brands.

For buying, the plugin relies on Shop.app. Its marketplace listing says that a user who is ready to buy can check out instantly with Shop.app. Gareth also wondered where his money would end up. On that point the listing makes its own claim, calling it the best part: "Each purchase directly supports brands you love." In Gareth's case, the brand behind the scarf is the one that the listing says his purchase supports.